A product lead at a furniture company has a new chair design and wants a cost analyst, an ergonomics reviewer and a materials specialist to look at it at once. She is building this with AI agents and wonders whether the arrangement has a name. Anthropic's "Building Effective AI Agents" guide calls it the concurrent orchestration pattern, a form of parallel workflow. Multiple agents run simultaneously on the same task, and each provides independent analysis from its own perspective or specialization. The guide compares it to the fan-out/fan-in cloud design pattern, in which work spreads out to several workers and the results come back. Results are often aggregated, but they are not required to be. She can merge the three reviews into one report or keep them as three separate opinions.